**Troubleshooting: entity resolution with Claude in a knowledge graph**

Entity resolution merges different surface forms of one entity into a single canonical node. These entries apply to the Claude Cookbook's Python knowledge graph pipeline, which resolves with `claude-sonnet-5-5`.

**One person appears as two nodes because the names look different.**
String similarity entirely misses a pair like "Edwin Aldrin" and "Buzz Aldrin". The pipeline has `claude-sonnet-5-5` cluster the names with the descriptions from extraction as context, which caught that case.

**Resolution fails on a very large candidate list.**
A single prompt holding ten thousand PERSON entities does not work. Apply blocking first, which means grouping candidates on inexpensive signals such as a shared last name, overlapping tokens or embedding similarity. Claude then arbitrates only inside each small group. Blocks of 50–100 entities need no change to the resolution prompt.

**A new document has to join an existing graph.**
Extract its entities and resolve them against the canonical set already stored, not against one another. Insert only the edges that are new. An entity needs a fresh summary only if its set of source documents has changed materially.

**It is unclear whether resolution helped.**
For every hand-labeled document, score the raw names and also the names mapped through `alias_to_canonical`, the dictionary that resolution produces. Here `raw_entities` is the extractor output, `norm` normalizes names for scoring, and `gold_names` is the labeled set.

```python
resolved = {
    norm(alias_to_canonical.get(e["name"], e["name"]))
    for e in raw_entities
    if e["source_doc"] == doc_title
}
missed = gold_names - resolved
```

Print `missed` to see what is still unmatched. Recall can fall after resolution when a verbose canonical name such as "Neil Alden Armstrong" is absent from the scorer's `alias_map.json`. That drop is a scoring artifact, and adding the name to the map fixes it.